For 0.20.0 servers to come up when a custom authorization service (a policy engine) governs access to self-hosted Claude Managed Agents, one version suffix has to change, and only in the new release's files. `@v1` blocks startup on 0.20.0, while the release you're leaving takes nothing else. On Kubernetes the edit goes in `server.config`; on any deployment it belongs in the 0.20.0 settings. The value to write there is `auth.server/authorizer@v2`, in place of `auth.server/authorizer@v1`.